**Updating an older single sign-on setting for a Claude Desktop on 3P gateway**

An administrator reviewing an existing gateway configuration for Claude Desktop on third-party (3P) may find `sso` given as the auth scheme. The current way to express that choice is `inferenceCredentialKind: "interactive"`. Nothing breaks if the old form stays, because it continues to work and has no announced end date. The deprecated form being replaced is `inferenceGatewayAuthScheme: "sso"`.